An on-call site reliability engineer notices that Claude's requests to one internal service have failed three times in a row, while its other connections work. Each failure is HTTP 503 with "credential injection temporarily unavailable; retry the request".

Claude Tag's federated agent access, which connects Claude to gateways, AWS roles, Google Cloud identities, and authorization servers, returns this status when something was briefly unavailable. The similar reason "injection capacity exceeded; retry the request" is handled the same way.

For an occasional failure, she asks Claude to retry after a minute. Because one connection keeps failing this way, she next checks that the authorization server or cloud provider behind it is reachable and healthy. After that check, she contacts her Anthropic account team.